**Checking a Slack workspace's Claude Tag settings from a terminal**

With a workspace identifier (prefix `slws_`) in the shell variable `ID` and an API key in `ANTHROPIC_API_KEY`, one command retrieves the workspace and its settings from `api.anthropic.com`:

```bash
curl https://api.anthropic.com/v1/organizations/claude_tag/slack_workspaces/$ID \
    -H 'anthropic-version: 2026-10-21' \
    -H 'anthropic-beta: experimental-claude-tag-2026-10-21' \
    -H "Authorization: Bearer $ANTHROPIC_API_KEY"
```

The command sends three headers: the API version, the Claude Tag beta value and the bearer authorization. The Claude API operation it invokes is the beta endpoint Get Slack Workspace.